The example workflow in the `/hookify` command file of Anthropic's hookify plugin begins with a user typing "/hookify Don't use rm -rf without asking me first". Claude is shown asking "Should I block this command or just warn you?", and the user selects "Just warn". Claude then creates `.claude/hookify.dangerous-rm.local.md`:

```markdown
---
name: warn-dangerous-rm
enabled: true
event: bash
pattern: rm\s+-rf
---

⚠️ **Dangerous rm command detected**

You requested to be warned before using rm -rf.
Please verify the path is correct.
```

The frontmatter has no `action` field, since `warn` is the default action.